Suppose a Claude Managed Agents agent must call GitHub's MCP server and that server needs a credential. Placing the credential in the agent definition is the wrong move, because the agent records only which server exists and at what URL. The secret is stored in a separate container called a vault, and each session attaches the vault when it is created. In the Go SDK's beta API, the split falls between two fields:

```go
// agent: anthropic.BetaAgentNewParams
MCPServers: []anthropic.BetaManagedAgentsURLMCPServerParams{{
    Name: "github",
    URL:  "https://api.githubcopilot.com/mcp/",
}},

// session: anthropic.BetaSessionNewParams
VaultIDs: []string{vault.ID},
```